A marketing technology lead is deciding whether to connect his company's Eulerian account to Claude. He wants the exact names of the tools involved, especially those for reporting, so he can brief his analysts.

The Claude marketplace listing for the Eulerian Marketing Platform MCP publishes a tool list. Four of the entries are batch reporting tools:

```
flat_aggregate_batch_reporting
dimensions_batch_reporting
kinds_batch_reporting
mcp_analytics_batch_reporting
```

Three further entries on the list are:

```
mcp_analytics_autoreport
getallowedwebsite_account
eulerian_tool_invoke
```

These seven are only part of the list, which also contains activation, data-mining and documentation tools. The integration connects Claude directly to a Eulerian Technologies account, and its reporting features include querying real-time and batch analytics data, running flat aggregate reports and scheduling automated reports. His analysts would ask for these in plain English.